Claude is more powerful at producing on-brand content in Claude Cowork when it can reach your systems directly. You decide what it may access and what permissions it has. The way to give it that reach is to go tool by tool: for every tool Claude should use, add a connector.